When a logistics firm opens a new warehouse, its systems analyst wants a script that reads Zoom's device groups, places new hardware into one, and changes what a device is associated with. She asks which permissions the three steps call for. The devices table in the granular OAuth scopes reference of the Zoom plugin, a partner-built Claude plugin in Anthropic's knowledge-work-plugins repository, gives these:

```
Get ZDM group info          device:read:list_groups:admin, device:read:list_groups:master
Assign a device to a group  device:write:group:admin, device:write:group:master
Change device association   device:update:zdm_device_assignment:admin
```

The first two endpoints are each listed with an `:admin` and a `:master` scope. Changing a device association is the exception, listed solely with `device:update:zdm_device_assignment:admin`. None of the three has an unsuffixed form in the table.